Marcus runs IT for a research institute where many analysts use Chat and Cowork in Claude Desktop rather than the Code tab. He wants his approved and blocked MCP server lists to reach them too. By default (Claude Desktop v5.1231.0 or later), the managed `allowedMcpServers` and `deniedMcpServers` lists are checked in local Code tab sessions only, so servers in an analyst's `claude_desktop_config.json` go unchecked in Chat and Cowork.

The setting he needs is `desktopMcpServersListScope`, which decides where the two lists apply to servers that users add to Claude Desktop. It can extend the check on `claude_desktop_config.json` servers to Chat and Cowork. It can also loosen things, applying just the denylist in local Code tab sessions. Marcus has to deliver it through managed settings, because it works from managed settings sources only.